**Stream Session Thread Events (Claude API, beta sessions API)**

Stream Session Thread Events is the streaming endpoint for a thread's events in the Claude API's beta sessions API. It takes the GET method:

```http
GET /v1/sessions/{session_id}/threads/{thread_id}/stream
```

The `/stream` segment comes directly after `{thread_id}`, the thread's ID, and the word `events` does not appear in the path. `{session_id}` is the ID of the session that the thread sits under.